`WebSearchTool20260318` is a web search tool variant with dynamic filtering in the Claude C# SDK. It applies to Claude 4.6 and later models, including Fable and Mythos, and is wrapped in a `ToolUnion`:

```csharp
new ToolUnion(new WebSearchTool20260318())
```

Web search is non-beta and is used through `client.Messages.*`. For older models, for Vertex, or for Foundry deployments hosted on Azure, `WebSearchTool20250305()` is the one to construct.